**Briefing: channel management with the Zoom Team Chat API**

The Zoom plugin is a Claude plugin for planning, building and debugging Zoom integrations. It lives in the partner-built section of Anthropic's knowledge-work-plugins repository on GitHub. Its team-chat skill includes a short guide to managing channels through the Zoom Team Chat API, kept in the file `partner-built/zoom-plugin/skills/team-chat/examples/channel-management.md`.

**The two typical jobs.** The guide names two use cases. The first is retrieving the channels that a given user can see, so that the user can choose one as a destination. The second is creating channels. The skill qualifies the second job: creation applies only where both the API and the account's policy support it.

**A pitfall for each job.** Listing has a common failure. The skill attributes many "can't list channels" problems to a missing `chat_channel:read` scope, a scope being a named permission that an app is granted. The skill's word is "many", so the missing scope explains a large share of these reports without being the only possible cause.

Creation has a different obstacle. Zoom admin policies may prevent channels from being created, the skill warns. This matches the condition attached to the creation use case, since account policy is one of the two things that must allow it.

**What this means for planning.** A developer building a destination picker should confirm that `chat_channel:read` is in place. A developer adding channel creation should treat it as conditional, because admin policies on the account may block it.